`AnthropicBedrock`, the client for Amazon Bedrock, has a `us-east-1` region fallback that clients for Claude Platform on AWS do not share. On Claude Platform on AWS, the Anthropic-operated service billed through AWS Marketplace, the region is required and comes from a constructor argument or the `AWS_REGION` environment variable. Migrated code that relied on the fallback must state its region, or client construction throws. The Ruby client takes it as an argument, next to the equally required workspace ID:

```ruby
client = Anthropic::AWSClient.new(aws_region: "...", workspace_id: "...")
```